**Azure admin here. Our SaaS app gives customers Claude by way of Microsoft Foundry, and I've got the subscription ID and tenant ID ready. Do I just enter them in the Verification Portal?**

No, stop before you click **Link account**. When your own customers use Claude through your product on Claude in Microsoft Foundry, you shouldn't link the Azure subscription yourself in Anthropic's Verification Portal. Your Anthropic account team links your Foundry organization instead, so your next step is to contact them. The mistake would be hard to reverse, because a cloud account linked through the portal can't be unlinked by you. Only your account team or Anthropic support can do that.